**I have ten claims to check against four documents. Surely one agent with "double-check your findings" in the prompt does the same job as a Claude Code dynamic workflow?**

Not reliably. A single agent checking many claims accumulates every source document in its context window and starts skimming partway through the list. "Double-check your findings" is only an instruction, and under context pressure it gets skipped.

A dynamic workflow makes verification structural. Claude writes a JavaScript orchestration script, the Workflow tool runs it, and the script spawns one verifier subagent per claim, each with a clean context. A skeptic stage follows because the code sequences it there. The trade-off is tokens, since many subagents use substantially more of them. One agent remains the right choice when the task fits a single context window and needs no independent verification.